**Q: A teammate says that to lower effort halfway through a Claude API chat, I should write "use low effort" in a system message and update the request's effort to match. Correct?**

Neither part is how per-message effort works. This beta feature takes three things:

1. A `role: "system"` message in `messages` whose `content` is empty and whose `output_config.effort` holds the new level.
2. The `mid-conversation-output-config-2026-07-01` beta header on the request.
3. A top-level `output_config.effort` value that you leave unchanged.

The message looks like this:

```json
{"role": "system", "content": [], "output_config": {"effort": "low"}}
```

The level goes in the structured field, with no text in `content`. Leaving the top-level value alone is what lets the cached prefix still match. The model must support per-message effort.